**`chat.fontSize` and `chat.fontFamily` in the Claude Code chat panel**

`chat.fontSize` sets the size, in pixels, of the conversation text and the prompt box in the Claude Code VS Code extension's chat panel. Code blocks and tool output scale with it. `chat.fontFamily` sets the font of the conversation text and the prompt box. Both settings require VS Code 1.104 or later, and, like the other chat font settings, both also style VS Code's built-in chat.